An acquired company does not have to give up its existing identity provider, and a team switching providers can make the move one domain at a time. Both are possible because a company can connect several identity providers, each configured with its own single sign-on and directory sync (SCIM). This capability is part of centralized management in Claude Enterprise, whose console is at admin.claude.com.